**Q: I know this SharePoint file is labeled, but the Microsoft 365 connector's log in Claude Desktop shows no label for it, and Claude reads it freely. Where do I look next?**

Look at the Microsoft side. Check that sensitivity labels are enabled for SharePoint and OneDrive files, which Microsoft's Purview documentation describes at https://learn.microsoft.com/en-us/purview/sensitivity-labels-sharepoint-onedrive-files.

Microsoft reporting no label for an item is one of the known reasons that Claude reads content whose label is in the local Microsoft 365 connector's `sensitivityLabels` block list. For files, the relevant evidence is the `read_sensitivity_labels_observed` line in the connector's log, `mcp-server-office365-builtin.log`, which is in Claude Desktop's logs directory. Its `observedLabelIds` value is what you compare with the label GUIDs you listed.